Overnight batch jobs at a publishing house occasionally freeze. Gareth, who looks after them, traces the problem to a Model Context Protocol (MCP) client that asks a typesetting server for a result and then waits forever, leaving stuck connections piling up by morning.

The MCP 2026-07-28 specification addresses this with timeouts. Implementations SHOULD establish timeouts for all sent requests, to prevent hung connections and resource exhaustion. If neither a success response nor an error response arrives within the timeout period, the sender SHOULD cancel the request and stop waiting.

The way Gareth's client cancels depends on its transport. On Streamable HTTP, it closes the response stream for that request, which constitutes cancellation. On stdio, it sends a `notifications/cancelled` notification referencing the request ID. In either case the client stops waiting, so the batch job can move on.